**Q: I heard something is changing with auto mode in Claude Code early in 2027. What's happening, and do I need to do anything?**

Yes, you probably do. Anthropic published a deprecation notice dated December 18, 2026, saying that starting February 16, 2027, auto mode will require server-side safety checks and that client-side checks will stop working. To keep using auto mode, you need to update your Claude products, such as Claude Code and Claude Desktop, and check any gateway you use, both before February 16, 2027. The notice also covers scripts, CI jobs, GitHub Actions and self-hosted runners, so include those in your review.